**I assumed the UserTesting plugin for Claude was only for dedicated researchers. I'm a product manager, so is it aimed at someone else?**

It is aimed at you too. The Claude marketplace listing for the UserTesting plugin names four groups it was built for: designers, product managers, marketers, and researchers. Researchers are one audience among the four, and product managers are named explicitly. What these people share, in the listing's words, is that they "need real customer understanding at AI speed." That phrase is the listing's own description of the intended users. For any of those roles, the plugin offers a natural-language way to plan a test, launch it and retrieve the results from an AI chat interface.